Under Enterprise Frontier Safeguards (EFS, beta on Claude Platform), the Compliance API begins recording activity once the terms are accepted. In a Claude Console organization that has EFS, you can't switch it off yourself. Its reach can grow later, because an organization that gets linked to your Verification Portal profile after acceptance can receive it too. It has a boundary as well: when a Claude Console organization has a parent organization, the Compliance API spreads neither to the parent nor to the other organizations under that parent.